Permission rules in Claude Code pre-approve or block specific tools, and you add them on top of a permission mode. The mode sets the general baseline for what Claude can do without asking, while the rules target individual tools. Deny rules, which block tools, apply even in `bypassPermissions` mode. Separately, every permission mode carries its own rule for writes to protected paths.